Midway through a Zoom SDK upgrade, a web developer finds that a call used across her codebase has been renamed and that an event now delivers its data in a different shape. She needs a way to contain both changes while the upgrade proceeds.

The SDK Upgrade Workflow in the partner-built Zoom plugin, kept in the anthropics/knowledge-work-plugins repository, covers this in its sixth step, applying compatibility guards. It lists three:

- Wrap renamed or deprecated calls behind adapters.
- Keep temporary compatibility mappings for payload changes.
- Add feature flags for behavior toggles when needed.

The renamed call gets an adapter, and the changed event gets a mapping that is meant to be temporary. A feature flag is added only if a behavior needs toggling. The step follows extracting required actions per version hop and precedes validating that hop.